**Long agent sessions on Claude Fable 5.2: a textbook passage**

Agent sessions that run for hours are among the typical uses of Claude Fable 5.2 (`claude-fable-5-2`), a model built for demanding reasoning and long-horizon agentic work. Four properties of the model and the platform shape how such a session is written.

The first is that thinking is a constant. Claude Fable 5.2 uses adaptive thinking, a mode in which the model itself decides how much to think. No other thinking mode exists for this model, and no setting turns adaptive thinking off.

What the developer does control is effort. The effort parameter steers the depth of thinking, and with it latency and cost. Because an agent that drafts a full analysis has different needs from one that performs small lookups, a level is chosen workload by workload. When a Claude API request names no level, Claude Fable 5.2 uses `high`.

The third property concerns history. Over a long session, a program may be tempted to tidy the conversation by rewording an old user message or changing some other earlier turn. Preserved thinking attaches a cost to this: once earlier turns are edited, thinking blocks, which hold the model's thinking, are invalidated. An agent loop for Claude Fable 5.2 that adds new turns and leaves old ones untouched avoids that cause of invalidation.

Finally, a request along the way may meet a classifier refusal. The application can respond with a fallback, sending the request again to another Claude model, so a loop that runs unattended has a defined next step when a refusal arrives.